**Pricing a ticket-to-patch bot**

Every morning, an e-commerce team's bot picks up small bug tickets, such as a wrong label or a broken date format, and proposes a fix for each. The tasks are narrow and numerous, so the developer cares about a good match for limited scope and about the monthly bill.

Claude Sonnet 5.6 matches that description. Anthropic launched it on December 21, 2026, built for well-scoped coding, agent, and enterprise workloads. To call it, the bot uses the model ID `claude-sonnet-5-6`.

At launch, Claude Sonnet 5.6 was priced at $2 USD per MTok (million tokens) of input and $10 USD per MTok of output. A month in which the bot sends 20 MTok and receives 4 MTok costs $40 for input and $40 for output, or $80 in total.